To sign an open-source project up for free, regular scans by Anthropic's strongest models, a core maintainer submits a pull request on GitHub. This route is for projects that are eligible, which Anthropic says is decided case by case. The pull request goes to the repository of the service itself, OSS Scanner, which Anthropic announced on Oct 8, 2026.